**Hackathon starts in ten minutes and I've never touched the Claude API. How many steps to get a key?**

Four, all in the Claude Console, and they give you a Developer API key, the secret that lets code call Claude:

1. Go to platform.claude.com and sign in, or create an account.
2. Open the API keys page, `platform.claude.com/keys/api-keys`.
3. Click **Create key** (then **Somewhere else** if other ways to connect are offered first), name the key, and set **Expires**, **Linked account** and **Scope**. **Expires** can't be changed later.
4. Copy the key and store it safely. The full value is shown only once.

Your role must allow key creation, and these steps apply to the Claude API, not to Claude on a cloud platform.